`estimate.py` is the script that the support-desk example in anthropics/single-agent-loop-kit uses to size the baseline eval from the `probe` variant, the two paid calls on `t08` and `t09`:

```bash
python3 ../../skill/scripts/estimate.py .claude/hillclimb/support-desk probe --tasks 19 --reps 2 --heavy 3
```

It prints a token range for the full baseline and a likely figure, which assumes that three of the nineteen tasks are as heavy as `t09`. The number is rough on purpose. Once the baseline has run, estimates are drawn from the baseline itself and come much closer.